Twenty-four hours is the window for bringing back an unavailable storage bucket or key on Amazon Bedrock. A longer outage can cut the end customers who rely on that bucket and key off from the covered models. Two other duties go with this one for a platform serving Claude to end customers: watching each customer's approval status, and checking new customers against the most recent eligibility list. Together these tasks keep Enterprise Frontier Safeguards (EFS) access working.